**Q: I'm on our company's Enterprise plan. My teammate can use `/schedule` in Claude Code and I can't, even though we both sign in with claude.ai. What could be different about my account?**

Your roles are a likely difference. In an Enterprise organization that manages access with custom roles, the `/schedule` command is unavailable when none of your roles includes the scheduled tasks permission, which sits under **Remote sessions**. Your teammate may hold a role that has it. Ask an Owner to add the permission to one of your roles.

Switching to claude.ai/code/routines doesn't get around this, because your organization's settings and roles must allow scheduled tasks there too. Cloud scheduled tasks in Claude Code are in research preview, including on Enterprise plans.